**I ran into `BetaServiceAccountTarget` while working with federation rules in the Claude API. What's it for?**

`BetaServiceAccountTarget` is an object in the Claude API, used with the beta federation rules under `/v1/organizations/federation_rules`, that binds to a fixed service account by ID. The service account is identified by its ID and stays fixed. It has a different job from the `BetaFederationRuleMatch` object, which decides whether an incoming JWT (JSON Web Token) qualifies for the rule. Working with these rules through the federation rule endpoints requires an OAuth access token with the `org:admin` scope, and Admin API keys are not accepted.